When Anthropic's code-migration kit was first dogfooded, by migrating toml 0.10.2 from Python to TypeScript, one source file had to be picked for a stress test of the migration rules. The pick was made on "criteria, not taste", in the words of selection.md, a run artifact kept in examples/run1-toml of the code-migration-kit-with-claude-code repository. The file that won the selection was encoder.py, at 304 lines.